**Questions and answers about the Finaloop plugin for Claude**

*Who built the Finaloop plugin?*
Finaloop did. Its entry in the Claude marketplace credits the plugin with the line "Made by Finaloop", which means that the name refers both to the plugin and to the organization behind it.

*Is it an Anthropic product?*
Anthropic is not named as the maker. The plugin is marked "Anthropic verified" in the marketplace, while authorship is attributed to Finaloop. The verified label and the maker credit are separate items on the entry.

*What is it for?*
According to its marketplace description, the plugin lets users work with their Finaloop books and business data from their AI assistant. The exact wording is: "Work with your Finaloop books and business data from your AI assistant."

*Whose data does that description refer to?*
It refers to the user's own, since it speaks of "your Finaloop books and business data".

*Where is the plugin listed?*
It appears among the plugins of the Claude marketplace, at `https://claude.com/marketplace/plugins/finaloop`. The same entry offers "View source" under the heading "Plugin source".